# Code review: a manual computer toolset loop in Python

The change under review answers computer actions without the tool runner. It uses the Anthropic Python SDK's `computer_toolset_20260801` with `desktop`, an instance of a `BetaAbstractComputerToolset20260801` subclass passed in the `tools` of `client.beta.messages.create()`. `message` is the reply.

```py
results = [desktop.tool_result(b) for b in message.content if b.type == "tool_use"]
```

**Comment 1: filter by toolset.** This hands every `tool_use` block to the driver. Keep only those where `b.toolset_name == desktop.toolset_name`.

**Comment 2: stop after an error.** `tool_result()` reports a refusal or failure as an `is_error` result, so the comprehension carries on and runs the later actions. Once one computer action in a turn errors, the rest must not execute.

**Comment 3: `break` is not the fix.** A skipped `tool_use` still needs its own result. Suggested version:

```py
from anthropic.types.beta import BetaToolResultBlockParam

uses = [b for b in message.content if b.type == "tool_use" and b.toolset_name == desktop.toolset_name]
results: list[BetaToolResultBlockParam] = []
for use in uses:
    if results and results[-1].get("is_error"):
        results.append({
            "type": "tool_result", "tool_use_id": use.id, "toolset_name": use.toolset_name, "is_error": True,
            "content": "Not executed: an earlier computer action in this turn failed.",
        })
    else:
        results.append(desktop.tool_result(use))
```

Each placeholder has `is_error` set, so all remaining actions are skipped too.

**Comment 4: error wording in the driver.** One method does `raise ToolError(str(exc))`. Whether a tool raises `ToolError` (from `anthropic.tools`) or some other exception, its text reaches the model unredacted and the run goes on. A backend exception's message can hold screen content, a host name or a session token. Replace it with a fixed phrase.

**Comment 5: one exception behaves differently.** `ToolsetUsageError` indicates a mistake in our code or options. It propagates and ends the run, unlike `ToolError`.